**Q: How do I keep my MCP App's content out from under Claude's navigation bar and chat input? Where do the numbers come from?**

The host gives them to you in `hostContext.safeAreaInsets.{top, right, bottom, left}`. Each is a pixel value describing how far the safe area, the region Claude's own UI doesn't obscure, is inset from that edge.

You can apply them in two ways, depending on the container. For an ordinary layout, set them as padding on the app's root container. For a scroll-snap container, set them as `scroll-padding`, which makes items come to rest inside the visible region. Users can't interact with anything rendered outside the safe area, so cover all four sides.